The Update Plugin Marketplace endpoint (`POST /v1/organizations/plugin_marketplaces/{marketplace_id}`) of the Claude API's Plugins API does not update a member's personal plugin marketplace. A request that names a personal marketplace in `marketplace_id` is answered with HTTP 403. The endpoint exists to set the default installation setting of marketplaces that belong to the organization itself, and it is available to Claude Enterprise organizations only.